A developer supervising a bookstore's newsletter agent sees it ask to overwrite the September template when it should be editing October's. She wants to refuse, and she wants the refusal to carry the correction with it.

She is attached to the Claude Managed Agents session through the beta command of the `ant` CLI:

```sh
ant beta:sessions connect <session-id>
```

Because the tool call is paused for approval, the input line reads **Allow tool call?** with **Yes**, **No** and **No, and tell the agent why**. Whichever she chooses, the CLI sends a `user.tool_confirmation` event, the event that answers a waiting tool call, so she never composes it by hand.

The third option fits here. She selects it and types "Wrong month, edit the October template". That typed reason goes out as the event's `deny_message`.